Mythos 5.2, model ID `claude-mythos-5-2`, carries an access restriction on the Claude API: only verified organizations can use it. An organization that is not verified uses Claude Fable 5.2 (`claude-fable-5-2`) in its place. Claude Mythos 5.2 also succeeds Claude Mythos Preview (`claude-mythos-preview`), a deprecated model whose retirement date is still to be announced. Because of that succession, a request for "mythos preview" resolves to `claude-mythos-5-2` rather than to the preview ID.